Before you plan to connect Claude to a Model Context Protocol (MCP) server behind your firewall, check which product you are on, because the status differs. Claude Platform developers get this capability as a research preview, whereas Claude Enterprise lists it as available with no preview label. The capability in question is MCP tunnels, Anthropic's way of reaching servers in private networks.